When an advisor using the Claude for Financial Advisors plugin asks "how is [client]'s portfolio positioned", or says "rebalance [client]" or "map [client] to a model", the wording matches a trigger for one particular skill. The phrases "drift analysis", "rebalance rationale" and "portfolio review" match it too, as does the slash command "/portfolio-rebalance-review". All seven are the stated triggers of `portfolio-rebalance-review`, the skill in Anthropic's plugin that runs a portfolio review for a client or household.